An online course platform is adding a helper that reviews students' coding homework stored on GitHub. The developer has listed the GitHub service's address on her agent, and now wants the actions that service offers to be part of what the agent can use.

With Claude Managed Agents in the Go SDK (under `client.Beta`), this takes a second entry. An MCP server is an external provider of tools; `MCPServers` declares it, and an MCP toolset in `Tools` exposes its tools to the agent. Each `Tools` element is an `anthropic.BetaAgentNewParamsToolUnion`, and the MCP form sets `OfMCPToolset`. Both fields go in `anthropic.BetaAgentNewParams`:

```go
MCPServers: []anthropic.BetaManagedAgentsURLMCPServerParams{{
    Name: "github",
    URL:  "https://api.githubcopilot.com/mcp/",
}},
Tools: []anthropic.BetaAgentNewParamsToolUnion{{
    OfMCPToolset: &anthropic.BetaManagedAgentsMCPToolsetParams{
        MCPServerName: "github",
    },
}},
```

The link between the two is the name. `MCPServerName` matches the `Name` from the declaration, which here is `"github"`.